**We serve lots of customers through the Claude API. How do I mark which one a given request was made for?**

Put the customer's user profile ID in the `anthropic-user-profile-id` request header. A user profile is the Claude API's record of an entity your platform serves, such as an end-user of your product or a company you resell Claude access to. Sending the profile's `id` in that header attributes the request to that entity.

Three kinds of Claude API request can carry the header: Messages requests, Message Batches requests and token counting requests. The value is the profile's `id`, which has the form `uprof_...`:

```
anthropic-user-profile-id: uprof_011CZkZCu8hGbp5mYRQgUmz9
```